A freelance developer named Tomás juggles three client projects and started conversations for all of them on claude.ai. With the bakery client's project open in VS Code, he goes looking for yesterday's conversation about the logistics client's code and can't find it.

Nothing is lost. The Claude Code VS Code extension lists cloud sessions, the ones started on claude.ai, under the **Cloud** tab of **Session history** or the sessions list (the tab was called **Web** before v2.1.333). When the folder open in VS Code is a GitHub repository, that tab shows only the sessions belonging to that repository. Tomás has the bakery repository open, so he sees only bakery sessions. Opening the logistics repository shows its sessions instead.

Resuming these sessions in the extension requires signing in with a claude.ai subscription.